**How should I treat the `--state` file when moving `axt-verify` to a newer release, given that I might have to back out?**

Keep using it, and copy it first. When upgrading the verifier for the Access Transparency transparency log (beta), `--org`, the `--state` file and the schedule all stay the same. A release that rebuilds the new leaf version clears the failures on that file, and the append-only check resumes where the last run ended.

Before the newer release's first run:

```bash
cp /var/lib/axt-verify/25f6429a-3293-49bf-afed-cb312911554b.state \
   /var/lib/axt-verify/pre-upgrade.state
```

If you back out, give the earlier release that copy. Handed a file that the newer release saved, it reports every event waiting for a checkpoint as a verification failure.